`prompts/03-stress-test.md`, part of Anthropic's Claude Code Migration Kit, says to pick test files "by criteria, not taste". Candidates are scored on how many of the rulebook's riskiest sections and gap inventory rows they exercise, and the top `[3]` are taken. Claude writes the selection, its scores and file:line proof to a report under `migration/stress-test/`. The commit of that report is queued for the human at the gate, because commits are denied in-loop by design.